**Showing what is new, gone or altered in an html-plan block**

To tell a reader whether a line in a plan is new, gone or altered, an author using the html-plan plugin relies on one convention that runs through its line-based blocks. The first character of the line carries the status. Something changed begins with `~`, something removed begins with `-`, and anything added or proposed begins with `+`. In a `doc-machine` block, which draws a lifecycle, a proposed arrow therefore looks like this:

```
+ failed  -retry->  sending   : retry ×3
```